A technical lead is writing a migration checklist, because his team may move its weekly bulk Claude jobs from a direct API key to a cloud provider. He expects to rename the model and change version headers for each destination.

The examples for creating a Message Batch show less work than that. On the Claude API, Claude Platform on AWS and Google Cloud (Anthropic managed), all three use the model ID `claude-opus-5-5` and the header `anthropic-version: 2026-10-21`. They differ in URL, authentication and workspace.

The Claude API example posts to `api.anthropic.com` with `Authorization: Bearer $ANTHROPIC_API_KEY`. The AWS example posts to `aws-external-anthropic.$AWS_REGION.api.aws`, signs with AWS SigV4 and names the workspace in an `anthropic-workspace-id` header. The Google Cloud example posts to `claude.googleapis.com` with a `gcloud` access token and puts the workspace ID in the URL path.